To check which Claude conversations have been shared in the past, a user doesn't need to open each chat one at a time. Claude keeps a log for this purpose. It is reached by opening Settings, going to Privacy, locating the section titled Your data, and pressing "Manage" beside Shared chats.